**`error.details.domain_id` in a `domain_already_exists` response**

`error.details.domain_id` carries the ID of the domain entry that conflicts with your request when the Claude Tag API returns `domain_already_exists` (status `409`). The accompanying message reads:

```text
another Bundle Domain of the bundle has the same match and action
```

"Bundle Domain" means a domain entry, one of the entries through which a Bundle allows or blocks hosts. The API is in beta for Claude Enterprise organizations only.